**Letting Claude adapt an output format in an Agent Skill**

Some outputs benefit from a starting layout that can change with the case at hand. An Agent Skill on Claude Platform can allow this by describing its layout as "a sensible default format, but use your best judgment." Placeholders reinforce the latitude:

```markdown
## Key findings
[Adapt sections based on what you discover]
```

A final instruction tells Claude to adjust the sections as the specific case requires. Together these choices make up the flexible-guidance variant of the template pattern.